**Limits of the Claude model transition strategies**

Anthropic's strategies for adapting to Claude model transitions, such as early testing of newer models, memory, past-chat search and projects with custom instructions, are not perfect. They can only go so far toward preserving or replicating the unique experience of interacting with a particular model once it has been retired. Anthropic states this limit openly and recognizes that this experience is intrinsically important to many users.